**Case Notes: Claude in Healthcare and Life Sciences**

These notes cover three stories that Anthropic's Claude Resources page files under healthcare and life sciences. Each uses Claude in a different role.

**Case 1: Curative and provider contracts.** Curative's project is a national provider network, and the company is building it with agents on Claude. One of them is a deal-making agent. The Claude Resources page puts its volume at more than 2,000 provider contracts negotiated a week.

**Case 2: Human-agent teams.** The article "How healthcare organizations use Claude Tag" covers Insight Health, Tennr, and Medallion. All three are building human-agent teams, in which people and agents work together, with Anthropic's Claude Tag product.

**Case 3: MacCoss Lab and a large codebase.** Brendan MacLean is a Claude Developer Ambassador, and his lab, MacCoss Lab, is part of Anthropic's Claude for Open Source program. The lab has a methodology for onboarding new developers to its 700,000-line codebase. MacLean applied that same methodology to Claude Code, and Anthropic's summary says that it works on Claude Code too. The account is titled "Onboarding Claude Code like a new developer: Lessons from 17 years of development."

**How the cases differ.** At Curative an agent carries out negotiations, and the reported measure is weekly contract volume. At Insight Health, Tennr, and Medallion the subject is the makeup of the team. At MacCoss Lab the subject is preparation, since Claude Code was brought into the codebase by the process already used for new human developers.